The Claude API, as a platform, gives OpenTelemetry the status "Available" twice: once for the Messages API and once for Managed Agents. Both entries apply to all models. OpenTelemetry (OTel) is a vendor-neutral standard in which a trace records one request through a system and a span records one step of it. On the Claude API, then, a developer can trace Messages API requests and Managed Agents sessions alike, whether the model is `claude-opus-5` or `claude-sonnet-4-6`.